"Learn to work agentically," a section of Claude Academy's AI Fluency for Scientists (beta), contrasts chat with agentic work. In a chat you direct every step, so the AI saves you time only while you are there. Working agentically means handing over a whole workflow and testing whether you can trust the result. Learners finish with a tested skill that does part of their work and an agent that reports on their field every week.